**Briefing: the evidence standard of the configuration interaction audit**

*Subject.* The Claude Security plugin for Claude Code runs a configuration interaction audit as stage 3 of its attack-surface-analysis skill. Its findings are joint effects of runtime options, in two classes: combinations that implicitly disable a security feature, and inconsistent combinations that the program accepts. Steps 6 and 7 govern what a finding must show before it is reported.

*Proof.* Option names, documentation and configuration intent are never grounds for asserting a joint effect. For each finding Claude records:

- the exact option names and values, and the source layer each comes from;
- the code that connects the options, quoted verbatim with file:line;
- a trace running from configuration load, through normalization, to the decision point where the effect shows;
- proof from the loader's and validator's code that the configuration is accepted without an error, a warning or a documented description;
- the smallest change from the default configuration that realizes the effect.

*Incomplete traces.* A candidate whose trace Claude cannot finish is unproven. It stays out of all claims and counts, and goes on a separate list that states what blocked the trace.

*Adversarial validation.* Every finding of either class is handed to a clean agent. That agent receives the exact option names and values, the claimed joint effect and the affected enforcement point (the code location where the check executes). It does not receive the auditor's trace or notes. Only findings that are confirmed enter the report and its counts; refuted and unresolved items are recorded separately. Byproducts flagged to the user, such as an undocumented single-option disable or a likely vulnerability, also go to a clean agent.